Domain proof and publishing are what you do to open a Linked billing app (Claude Platform OAuth, beta) to customers, and Anthropic then reviews the app. If Anthropic invoices your organization for its API usage, the app skips that review. Before starting, you need the Admin role in your organization and an app that is already set up for Linked billing. A new app begins in testing, where only named test users can link.